An esports tournament platform runs its agents on a Kubernetes cluster. The bracket management tools use a certificate signed by the company's own authority, and a developer needs the agent server to trust it.

A Kubernetes install of self-hosted Claude Managed Agents takes a private certificate authority from a ConfigMap. The bracket tools are a Model Context Protocol (MCP) server, which provides agent tools. The developer saves the authority's certificate as `ca.pem`, then checks the server values file for `server.trustedCA.configMapName`.

If the value is already set, the certificate gets added to that ConfigMap's `ca.pem`. If it isn't, the developer sets it to `cma-trusted-ca` and creates the ConfigMap:

```bash
kubectl -n cma-server create configmap cma-trusted-ca --from-file=ca.pem
```

After the server has the certificate, the developer allows the MCP host in the settings file and applies that change.